# Worked example: comparing database vendors with a Claude research agent

A team wants Claude to work out why reported benchmark results for three database vendors disagree. Claude's latest models can locate and synthesize information from many sources, and the prompt is built in four steps.

**Step 1: define success.** The team states what a successful answer contains: one explanation per disagreement, with the evidence behind it.

**Step 2: ask for verification.** The prompt tells Claude to confirm each claim across multiple sources.

**Step 3: add structure.** The question is complex, so the team includes Anthropic's sample for complex research:

```text
Search for this information in a structured way. As you gather data, develop several
competing hypotheses. Track your confidence levels in your progress notes to improve
calibration. Regularly self-critique your approach and plan. Update a hypothesis tree or
research notes file to persist information and provide transparency. Break down this
complex research task systematically.
```

This approach helps Claude move through a large body of material methodically and critique its findings as it goes.

**Step 4: allow delegation.** A subagent is a specialized agent that Claude hands part of a task to. Claude's latest models orchestrate subagents natively: they notice when delegation would help and do it without being told. The team therefore only makes a well-defined subagent tool available and describes it in the tool definitions, with no script for when to call it.

If trial runs show too much delegation, the team adds explicit guidance on when it is warranted. Subagents fit work that can run in parallel, needs isolated context, or forms independent workstreams without shared state, such as reading up on each vendor separately. Simple tasks, sequential operations, single-file edits, and work that must keep context across steps, such as weighing the hypotheses against one another, should be done directly.